Skiers ask a resort's chat assistant about trails and lifts. Its long instructions never change and are cached, but on a chairlift guests can switch to replies short enough to read with cold hands. The developer wonders whether that takes a second prompt or a beta endpoint.

It takes neither. One Claude API request in TypeScript can mark the stable system prompt with `cache_control` and put the late instruction at the end of `messages` as a mid-conversation system message:

```typescript
const response = await client.messages.create({
  model: MODEL_ID,
  max_tokens: 16000,
  system: [
    { type: "text", text: STABLE_SYSTEM, cache_control: { type: "ephemeral" } },
  ],
  messages: [
    ...history,
    { role: "user", content: userMessage },
    { role: "system", content: "Terse mode enabled - keep responses under 40 words." },
  ],
});
```

This is the ordinary `client.messages.create`, with no beta header. `MODEL_ID` must name a model that supports mid-conversation system messages; others return a 400. The cached prefix stays intact because `STABLE_SYSTEM` is untouched.